To make a Claude Opus 5.6 agent pause over what its tools return, a developer can tell it so in the system prompt. An example wording is "After each tool result, reflect on what it shows and plan your next step before you act." The sentence requests two things at every step: a look at the result and a plan for what follows. What it asks for is more interleaved thinking, the part of adaptive thinking that takes place between tool calls.